**A monthly cap, a starting model and someone to ask**

An IT lead at a logistics firm keeps a wiki note telling staff which model to pick in Claude Desktop, where to request more usage, and whom to email. He also budgets by the month.

Claude Desktop v20.24353.0 (2027-01-05) added four managed keys that fit. Their MDM names, used in plist or registry deployment, are:

- `inferenceTokenWindowPeriod`: when the token cap resets, `hours` or `monthly`
- `defaultModel`: the default model
- `usageLimitRequestUrl`: the usage request link
- `organizationHelpContact`: the internal help contact, with `name` and `email`

For a local file or bootstrap remote configuration, the JSON paths differ from those names:

```json
{
  "tokenLimits": { "windowPeriod": "monthly" },
  "models": { "defaultModel": "<string>" },
  "appearance": {
    "usageLimitRequestUrl": "<string>",
    "helpContact": {
      "name": "IT Service Desk",
      "email": "help@example.com"
    }
  }
}
```

He replaces the `<string>` placeholders with his model and his link.